**Counting accounts that really called your tools**

To learn how many Claude accounts actually used a directory server's tools, an author needs a figure that leaves out connection attempts and browse-only sessions. The developer portal has one among its beta metrics: distinct accounts with one or more `tools/call` requests during the last 30 days. Authors who remember the old card should expect a much smaller number in most cases. The renamed card is called Used a tool.